Leo is an architect whose firm shares a Slack channel with a construction company. He has watched the builders ask Claude questions there all week, so he tries it himself. The reply, visible only to him, starts: "This is a shared Slack Connect channel, and here I only act on requests from people in the host organization with a connected Claude account".

This is Claude Tag, the Claude app that responds to `@Claude` in Slack, applying a limit. A Slack Connect channel is one shared between companies, and the company that set up Claude in this channel, here the construction company, has limited it to its own members. Leo belongs to the other company, so Claude doesn't act on his request.

To get his answer, he can move the conversation to an internal channel that belongs to a single workspace, or to a DM, and mention Claude there.